**Aleph plugin: which tools remove dashboard stuff?**

Five of the tools on Aleph's Claude Marketplace listing are dashboard deletion tools:

- `delete_dashboard`
- `delete_dashboard_custom_data_connect`
- `delete_dashboard_page`
- `delete_dashboard_section`
- `delete_dashboard_theme`

Going by the names, `delete_dashboard` targets a dashboard itself, while the other four target a custom data connect, a page, a section and a theme. Aleph is the plugin that connects Claude to live finance data for FP&A (financial planning and analysis), and these five sit in its tool list next to other deletion tools such as `delete_dimension` and `delete_folder`.